**Q: OK, I've made my Server-to-Server OAuth app in the Zoom Marketplace. Where do I actually turn on WebSocket events? I can't tell which screen it lives on.**

It is under the app's event subscription settings. The `setup-zoom-websockets` skill in the Zoom plugin for Claude gives these steps:

1. In your app, go to **Feature** → **Event Subscriptions**.
2. Add an Event Subscription.
3. Select **WebSockets** as the method type.
4. Select the events to subscribe to, such as `meeting.created` or `meeting.started`.
5. Save.

Saving generates an endpoint URL. In the skill's quick start, this is the second stage, between creating the Server-to-Server OAuth app and connecting over the WebSocket in code.